**Exporting traces from Cowork tasks and Code sessions**

An administrator running a third-party (3P) deployment of Claude Desktop with a configured telemetry collector may want OpenTelemetry traces delivered there too. That export became possible on 2026-07-16 with v1.22209.0, and it covered Code sessions and Cowork tasks. The capability shipped as a beta, under the configuration key `otlpTracesEnabled`.